**Say my `get_weather` tool never mentions "location" in its name or description, only as a parameter. Could Claude's tool search still match on that word?**

It can. Tool search on the Claude API covers four kinds of text in a tool definition: the tool's name, the tool's description, its argument names and its argument descriptions. Take this definition:

```json
{
  "name": "get_weather",
  "description": "Get the weather",
  "input_schema": {
    "type": "object",
    "properties": { "location": { "type": "string" } },
    "required": ["location"]
  },
  "defer_loading": true
}
```

Here `location` is an argument name, so it falls inside what gets searched. The coverage is identical for the regex variant (`tool_search_tool_regex_20251119`) and the BM25 variant (`tool_search_tool_bm25_20251119`), so your choice between them doesn't change which fields are examined.